**Textbook passage: the blocks that carry a tool call in the Claude Messages API**

Tool use in the Claude Messages API is an exchange of two kinds of content block. Claude makes a call by placing a `tool_use` block in its response, and the application answers by formatting a `tool_result` block. The application reads blocks of the first kind and writes blocks of the second. Each answer names its call in the `tool_use_id` field.

The simplest exchange involves a tool that finishes at once, such as `list_packages`, which lists the packages in a repository. The application reads the `tool_use` block from Claude's response, does the work, and replies with a `tool_result` block for that call.

In a loop that also runs async tools (slow tools whose work continues in the background, on models that support them), an error in a quick tool shouldn't end the loop. The call gets a `failed` result instead. This Python helper builds one:

```python
def failed_result(tool_use_id: str, message: str) -> dict:
    return {
        "type": "tool_result",
        "tool_use_id": tool_use_id,
        "content": message,
        "status": "failed",
    }
```

An uncaught error at that point would cost the program Claude's response and any late results (the final results of background calls) that it was about to send. The calls that those results belong to would stay `running`.

The ID also matters because a response isn't limited to a single call. With parallel tool use, Claude can call more than one tool in the same response. An application that declares several tools is therefore wrong to read the first `tool_use` block and stop. It goes through all of the `tool_use` blocks and pairs each `tool_result` with its call by `tool_use_id`.